Claude Cowork delivers professional outputs, such as spreadsheets whose formulas work and presentations that arrive already formatted. Cowork runs in the Claude Desktop app, where it accepts complex, multi-step tasks through a visual interface, and it can access your local files directly without manual uploads. Users on Pro, Max, Ultra, Team and Enterprise plans have it on macOS, Windows and Linux, where the desktop app is in beta.